Two edits turn up in a harness on Claude Fable 5.2: a size cap that drops media, and a reminder that is injected each turn and later stripped. Both invalidate thinking under the Claude API's preserved-thinking check. To decide which ranks higher, the team notes for each one the `pattern`, the file and line responsible, whether someone intended the edit, and the number of turns whose reasoning it forfeits. Whichever forfeits more goes first, since the ordering criterion is reasoning lost.